To have the Claude API start sending OpenTelemetry spans to your observability platform, create a destination in the Claude Console using the admin role. The **Add destination** button begins the configuration, and clicking **Add destination** again after completing the fields saves it. You can skip the **Name** field. All of this starts from your organization's OpenTelemetry settings page: https://platform.claude.com/settings/opentelemetry.